A grant writer spent an afternoon on detailed instructions for formatting budget narratives, yet Claude does not call on them when she asks for one. Deep in the instructions she had added a line saying to use them for every budget narrative, and it changed nothing.

Anthropic's November 19, 2025 guide to creating Skills explains why. A skill, defined in a SKILL.md file, has three core components: a name (a clear identifier), a description (when to activate) and instructions (how to execute). The name and description are the only parts of SKILL.md that influence triggering, meaning Claude's ability to call the skill for specialized knowledge or workflows. Her line about when to use the skill sat in the instructions, which govern execution only. It belongs in the description, alongside a name that identifies the skill clearly.